**Worked example: streaming with tools through the Go beta tool runner**

A developer has written a few tools for a Claude application in Go and wants to watch the text stream while the tool calls are handled automatically. The Anthropic Go SDK covers this with its streaming tool runner, a beta feature that builds each message and runs the tool calls it contains.

Two values are prepared first. `tools` is a slice of type `[]anthropic.BetaTool`, and `params` is a `BetaMessageNewParams` describing the request. With those and a context `ctx`, the rest is short:

```go
runner := client.Beta.Messages.NewToolRunnerStreaming(tools, anthropic.BetaToolRunnerParams{BetaMessageNewParams: params, MaxIterations: 5})
for events, err := range runner.AllStreaming(ctx) {
    if err != nil { log.Fatal(err) }
    for event, err := range events {
        if err != nil { log.Fatal(err) }
        fmt.Print(event.Delta.Text)
    }
}
message := runner.LastMessage()
```

The constructor lives under `client.Beta.Messages`. Its second argument, `anthropic.BetaToolRunnerParams`, wraps the request in the `BetaMessageNewParams` field and, in this example, sets `MaxIterations` to 5.

Reading the output takes two range loops. The outer one ranges over `runner.AllStreaming(ctx)` and yields `events` together with an error. The inner one ranges over `events` and yields a single `event`, again paired with an error. Each level has its own `err`, and each is tested before the code goes on.

The print statement runs for every event without a filter. That is safe because `event.Delta.Text` is empty for any event that is not a text delta, so only streamed text reaches the terminal.

The final line runs after both loops. `runner.LastMessage()` returns the last message, which the developer can keep for whatever the application does next.